**Centers of excellence, as defined in Anthropic's life sciences AI guide**

Centers of excellence, in Anthropic's Enterprise AI Transformation Guide for Life Sciences, are specialized teams dedicated to sustaining and expanding AI capability. The guide recommends establishing them and gives them three jobs. They develop best practices across functions, they provide technical support and troubleshooting, and they systematically test new use cases.